The `Anthropic-Worker-ID` request header matters to anyone who writes their own self-hosted worker for Claude Managed Agents (beta). The work queue statistics, returned by `GET /v1/environments/{environment_id}/work/stats`, report `workers_polling`, the number of workers that polled in the last 30 seconds. That number includes only workers that send this header when they poll for work. Omit it, and the count stays at 0 for your worker.